In a label-copywriting service for craft breweries, the only thing keeping one brewery's jobs out of another's workspace is an `if` statement in the backend. On Claude Platform on AWS, where AWS IAM controls access, a policy can enforce that boundary. Give each brewery a role with a policy like this, substituting the ARN of that brewery's workspace:

```json
{
  "Version": "2012-10-17",
  "Statement": [
    {
      "Effect": "Allow",
      "Action": "aws-external-anthropic:*",
      "Resource": "arn:aws:aws-external-anthropic:us-west-2:123456789012:workspace/wrkspc_01AbCdEf23GhIj"
    },
    {
      "Effect": "Allow",
      "Action": "aws-external-anthropic:CallWithBearerToken",
      "Resource": "*"
    }
  ]
}
```

The first statement restricts the role to a single workspace. The second has one job: it lets the role authenticate with an API key. `CallWithBearerToken` does not bind to a workspace ARN, so the first statement cannot supply it. If the brewery's role uses AWS SigV4 only, leave the second statement out.